The two-expert test decides whether a case in a Claude eval has unambiguous success criteria. Show the same output to two independent domain experts and ask whether they would agree on pass versus fail. A criterion that admits reasonable disagreement, such as "write a good summary", does not meet the bar. Scores on a case like that reflect the grader's opinion as much as the model's capability.